**Reading host files and running script through a URL**

Two things can happen through a URL alone, even inside a container with strict egress rules. Claude can read files stored on the machine running the browser, and script can execute in the page that is currently open. The first comes from a `file:` URL. The second comes from a `javascript:` URL, and it works whether or not `javascript_exec` is enabled. Both apply to the beta browser toolset in Anthropic's Python and TypeScript SDKs, where refusing such schemes is left to your driver.